`tres-import-contacts` is invoked at Step 7, Import Contacts, of the `tres-onboarding` skill in the TRES Finance plugin for Claude Code. It reads the user's labeled contacts file and imports the address-to-name mappings into the TRES address book. The step follows Step 6, where unidentified external addresses are exported for the user to label, and it precedes the final step, Rollup Rules.